Claude Design is a way to prototype a feature by describing it. A person explains the feature in a conversation with Claude, and Claude builds a prototype that the team can open and click through, which makes the idea easier to judge. When Claude has the team's design system, the collection of colors, type and components kept in one place in Claude, it assembles the prototype from the product's own components, such as its real buttons and forms.